**I found a new speed feature. Can I skip the eval?**

*A recent Claude Platform release note describes something that should cut our latency. It's official, so can we just ship it?*

No, a new find is held to the same eval rule as the levers you already know, and no kind skips it. Read its documentation page, then classify it by what it changes:

- **Request and display settings** (caching, streaming, thinking display) aim to shorten the wait, or its visible part, without changing what the model can do.
- **Loop and output changes** (input tokens, the agent loop, output tokens) alter what the model sees or writes.
- **Tradeoffs** (fast mode, effort, model choice, thinking off, limits on the longest task) exchange dollars, capability or answers for seconds.

Unless your own priorities set an order, test the kinds in that sequence.